Hana is leaving for three months, and a teammate will take over her pricing study for a hotel group. Her notes are scattered, and she needs a structure that lets someone else recreate the work.

According to the `/validate-data` skill in Anthropic's Data Analyst plugin, every non-trivial analysis should be documented for reproducibility. The skill supplies a markdown template with these headings:

```markdown
## Analysis: [Title]

### Question
### Data Sources
### Definitions
### Methodology
### Assumptions and Limitations
### Key Findings
### SQL Queries
### Caveats
```

Question holds the specific question being answered, and Methodology lists the analysis approach as numbered steps. The template supports one of the skill's presentation checks, which asks whether someone else could recreate the analysis from the documentation provided. Hana fills in all eight parts for her pricing study and hands over one document.